Millions of tokens and more than 30 minutes of running time mark an agentic or coding task as long-horizon work on Claude Platform. One token-spending level is designed for such tasks, but it requires a Claude 4.7 or later model and is missing from Claude Opus 4.6, Claude Sonnet 4.6 and Claude Mythos Preview. That level of the effort parameter is `xhigh`.